Twenty minutes into a provider outage, an on-call engineer notices that developers are still getting answers through the Claude apps gateway, but each one arrives late. He had assumed that after the first failure the gateway would remember the bad provider and skip it for a while.

It doesn't work that way. The gateway tries the entries under `upstreams` in `gateway.yaml` in order. While one of them is down, every request that reaches it still tries it and waits for it to fail before moving to the next entry.

The wait for a response to start depends on the provider. For `provider: anthropic` upstreams it is `timeouts.upstream_ttfb_ms`, 120 seconds by default. Other providers get up to one hour. Setting `timeouts.upstream_ttfb_ms` on gateway v2.1.295 or later shortens that for streaming requests, though not for non-streaming model requests.